**`host.name` missing from events and datapoints**

If Claude Code events and datapoints from a remote machine lack the `host.name` that was configured for Claude Desktop SSH sessions, check the custom attributes for a literal space. A space within a value of `OTEL_RESOURCE_ATTRIBUTES` can cause the machine name to be dropped from those signals, and removing it is the fix. To locate the offending value, open a terminal session on the remote machine and run `/status`.